A developer on a Claude subscription might build a Python or TypeScript project with the Claude Agent SDK, run Claude Code non-interactively with `claude -p`, use Claude Code's GitHub Actions integration, or use a third-party app that authenticates with the Claude subscription through the Agent SDK. From June 15, 2026, one allowance pays for all four activities for eligible users on Pro, Max, Team, and Enterprise plans: the Agent SDK monthly credit.